On his second work laptop, field consultant Emeka finds that Claude knows nothing about the preferences it learned on his first one. He goes looking for a cloud sync switch.

Claude Desktop on third-party (3P) keeps memory, the Markdown notes that Claude writes about a user's preferences and projects, on the device under this path:

```
local-agent-mode-sessions/.../memory/memory/
```

The app doesn't sync these files to a server, which is why the second laptop lacks them. The files themselves leave the device if the user exports them or an administrator copies them, so Emeka can export them or ask IT for a copy.

Local storage doesn't mean that the contents stay on the laptop during use. What Claude reads from the files becomes part of the session, so it goes to the organization's configured inference provider with the rest of the conversation.